**I'm a bit nervous about hooking an AI up to my exchange account. What would Claude be able to see on my Gemini account, and could it move my money?**

With the Gemini MCP plugin from the Claude plugin marketplace, Claude gets account-level insight into your own trading data on the Gemini exchange. That includes balances, positions, open and historical orders, account summaries and your trades. The access is read-only. On your second question, the listing says the server never moves funds, and it also says the server never stores your credentials. So Claude can read and discuss your holdings and order history through the plugin, while, by the listing's account, transferring money is outside what the server does.